**I noticed something called Infrahub while browsing Claude plugins. What is it, and who would want it?**

Infrahub, as it appears in the Claude plugin marketplace on claude.com, is a plugin for Claude Code. Its stated purpose is to support developing on top of Infrahub, so the plugin shares its name with the thing it helps you build on. The people it is meant for are developers doing Infrahub work who use Claude Code for that work. The plugin's marketplace page is at claude.com/marketplace/plugins/infrahub, and it describes the plugin as "A Claude Code plugin to support developing on top of Infrahub."